Marta leads a platform team whose tool servers are written in several languages, including TypeScript, Python and PHP. She wants to know how much library work stands between her team and servers that treat every request independently.

The relevant feature is the stateless mode of the official Model Context Protocol (MCP) SDKs. SEP-2567, "Sessionless MCP via Explicit State Handles" (created 2026-03-11, status Final), reported that every official SDK except PHP already had this mode when the proposal was written. The mode works by not generating a session ID. TypeScript uses `sessionIdGenerator: undefined`, and Python uses `stateless_http=True`.

Marta can plan her TypeScript and Python servers around those existing settings and treat the PHP servers as the exception. SEP-2567 is a historical record of the accepted design, so the current MCP specification is the authority for later changes.